**I assumed the Datarails connector for Claude only reads finance tables. Does it cover anything else, like exchange rates or our Excel formulas?**

It reaches beyond the finance tables. With the Datarails FinanceOS connector, Claude users can look up FX (foreign exchange) rates and DR.GET Excel functions. They can also browse three other areas: their company profile, their filebox and their org structure. The listing on Claude's plugin marketplace names these lookups alongside the work on business metrics, raw finance tables and data quality. All of this is looking up and browsing, since the connector is read-only and never creates, modifies or deletes financial data in Datarails.